**We still have services on `claude-haiku-4-5-20251001` and `claude-opus-4-5-20251101`. Is token counting only for the newest Claude models?**

No. On the Claude API, every active model supports token counting, and both of yours are on the supported list. That list also includes `claude-fable-5-2`, `claude-mythos-5-2`, `claude-mythos-preview`, `claude-opus-5-6`, `claude-sonnet-5-6`, `claude-haiku-5-5`, `claude-opus-4-8` and `claude-sonnet-4-6`, among others. Pass the ID of the model each service uses as `model` when calling `messages/count_tokens`. The choice matters: Claude 4.7 and later models and Claude Mythos Preview use a newer tokenizer that produces approximately 30 percent more tokens for the same text than earlier models do.